`@JsonTypeName("s3_upload")` placed on a tool class named `S3Upload` makes `s3_upload` the tool's name in the Anthropic Java SDK. Left unannotated, the class would be called `s3upload`, since the automatic conversion from camel case adds no underscore after a digit. The SDK takes the annotation's value exactly as written, and Claude's tool calls then carry that name.

```java
@JsonTypeName("s3_upload")
static class S3Upload {
    public String path;
}
```